Checking, weeks after a Claude account login, that a user's access hasn't ended is one reason an app would want a new ID token. The app can get one if its sign-in asked for that ability. Such a sign-in also produces a sign-in connection, which the user can end and the developer can end too. Signing in with Claude (beta) calls this option offline access.